A recipe-site aggregator sends Claude to browse cooking pages, and its developer wants two things from a single tool declaration: JavaScript execution switched on, and a prompt-cache breakpoint at that definition. He is unsure where each setting belongs.

The browser use toolset on the Claude Messages API handles both in one `tools` entry:

```json
{
  "type": "browser_toolset_20260801",
  "configs": {
    "javascript_exec": { "enabled": true }
  },
  "cache_control": { "type": "ephemeral" }
}
```

This is a client toolset, a fixed set of Anthropic-defined member tools that his application runs. Per-member settings live in `configs`, keyed by member name, which is where `javascript_exec` is enabled. The `cache_control` breakpoint sits on the entry itself and never inside `configs`. There is no `name` field, and no beta header is needed. If the members were deferred with `defer_loading`, the breakpoint would belong on a non-deferred tool instead.